**Q: I remember someone at Hebbia claiming that ordinary AI chat apps fail on most real questions, something like 84%. Did I get that right?**

Yes, 84% is the figure. In Hebbia's Claude customer case study, Product Manager Divya Mehta says basic AI chat applications fail to handle 84% of real-world queries. The number is her claim. She attributes the failures to the kind of question being asked: "These questions required analyzing vast amounts of data across multiple documents. Simple retrieval of relevant text wasn't enough—users needed comprehensive analysis to generate meaningful insights." Finding the right passage did not answer such queries, because users needed the material across many documents to be analyzed together.